**How the Go, Java, PHP and C# tool runners treat a failing tool**

The tool runner is a beta helper in Anthropic's Claude API SDKs that runs the agentic loop: it executes tools when Claude calls them and sends the results back. When a tool fails, Claude by default receives a tool result marked `is_error: true`. Four SDKs give the application no hook to examine that result before it leaves, so each has its own way to shape the error content.

In Go, a handler signals failure by returning an error, and the runner turns that error into the flagged tool result internally. Interception is not currently supported. A handler that needs different wording catches the error itself and returns a result in place of the error.

Java reaches the same outcome through exceptions. Whatever a tool's function throws is caught by the runner and converted automatically into an `is_error: true` result, and intercepting it is likewise not currently supported. Catching the exception inside the function and returning your own content puts the wording under your control.

PHP does not currently expose tool results before the runner appends them. An exception from a tool's `run` closure is caught and forwarded to Claude as an error result without any step from the caller. Inspecting or replacing that content takes the manual `pushMessages()` pattern.

C# offers a dedicated exception type. Inside the `Run` delegate of a `BetaRunnableTool`, catch the failure and throw `BetaToolError`, which the runner converts to a `tool_result` with `is_error: true` and the content you supplied:

```csharp
catch (HttpRequestException ex)
{
    throw new BetaToolError($"Weather service unavailable: {ex.Message}");
}
```

The same catch block is where a C# application logs the failure before Claude sees it.